The URL looks right, yet a property-rental platform's new verifier gets `404` from every path under `/v1/compliance/transparency_log/`. On the Access Transparency transparency log (beta), that status has several causes worth checking in turn:

1. The request carried no key.
2. The key is neither a Compliance Access Key nor a Console Admin API key.
3. The key is valid but has no log to read.
4. The requested position in the log is not available.

The response will not narrow down the third cause. An organization beyond the key's scope, one that does not exist, and one whose log has not been created yet look identical by design. A log is created when the first Access Transparency event is recorded after enablement, so a newly enrolled platform may simply have none yet.